**Do the usage views show only customer-paid requests?**

*We bill some features to the customer through Anthropic's linked billing and cover others ourselves. I figured a customer's usage in the Console would be just the calls they paid for, so we weren't planning to log anything.*

That assumption is mistaken, so plan to log it. Linked billing, which is in beta, lets you choose on each request whether the customer or your platform pays. Both monitoring views, the User profiles page in the Claude Console and the Usage and Cost Analytics API (beta), include every request for that customer, whoever paid for it. Keep your own record of which requests you sent as customer-paid.